A CMEK organization that relies on structured outputs loses them on the current Fable, and a team counting on Priority Tier will not find it there either. What the model does bring is separate capacity: its requests do not count toward the pool that Claude Fable 5 and Claude Fable 5.1 share, because it has its own rate limit. These conditions describe Claude Fable 5.2 (`claude-fable-5-2`).